**Assigning owners before go-live**

An operations team preparing to run agent tools on its own machines should name an owner for two security tasks: hardening the image in which commands run, and storing and rotating the key that the worker program authenticates with. In Claude Managed Agents (beta), both belong to whoever operates the worker hosts of a self-hosted sandbox. The credential in question is the environment key. It isn't used on Claude Models on Google Cloud (Anthropic managed) or Claude Platform on AWS, where platform credentials take its place.